The `build-agent` skill in Anthropic's Small Business plugin has a second way to begin for cases where the owner has not walked through the task in the conversation. Claude is told to ask the owner to describe, concretely, the last time they did it. The skill's reason is that real specifics tell more than an abstract description such as "I reconcile commissions." For getting a complete picture without an interrogation, it directs Claude to its file `reference/capture.md`.